Release-specific upgrade changes for self-hosted Claude Managed Agents 0.20.0 are cumulative. They are grouped by starting release, and a deployment takes on its own group plus every newer one. An operator on 0.17.0 applies the 0.18.0 changes and the 0.17.0 changes. An operator on 0.16.0 applies three groups: 0.18.0, 0.17.0 and 0.16.0. Installing the intermediate releases isn't necessary, but their changes still apply. The release number appears in the name of the archive that the deployment was installed from.